An IT administrator at a logistics firm keeps a spreadsheet matching laptops to employees, and every time a Claude Code telemetry event needs a name he looks the machine up by hand. His developers authenticate Claude Code with a direct API key, so `user.id` on their events points to the installation.

He can put the identity on the events themselves. In each user's managed settings file, he sets `OTEL_RESOURCE_ATTRIBUTES` under `env` with the email address and directory ID:

```json
{
  "env": {
    "OTEL_RESOURCE_ATTRIBUTES": "enduser.id=jdoe@example.com,enduser.directory_id=S-1-5-21-..."
  }
}
```

Each event then carries `enduser.id` with the email address and `enduser.directory_id` with the directory ID. The value is set per user, so every employee gets their own, and team attributes go into the same comma-separated string.